**Reviewing a PR that adds zero-output cache refreshes for Claude Mythos 5.2. What failure cases should the tests cover?**

Three. A keep-alive re-sends the previous request with `max_tokens: 0` to refresh a prompt cache entry. On Claude Mythos 5.2, Claude Mythos 5.1, Claude Fable 5.2 and Claude Fable 5.1, the rejected combinations that can arise are:

1. `stream: true`
2. structured outputs (`output_config.format`)
3. Message Batches

The first is solved by turning streaming off for that request. For the other two, use the 1-hour TTL. Forced `tool_choice` and `thinking.type: "enabled"` need no keep-alive handling, because these models already answer either one with a 400 error, so a previously successful request won't contain them.